**Scope of the provider's review in Manual mode**

The provider's review of **Manual** mode sessions in the Claude tab covers two kinds of action: shell commands, and the sub-agents that Claude starts. The reviewer is the model provider behind the organization's LLM gateway, and the review applies to Claude Desktop 19.28495.1 or later. The provider's decision on an action is called a verdict. Code sessions in **Manual** mode fall outside this arrangement, because they don't ask for a review of shell commands.